**The `thinking` field when nothing is sent: three groups of models**

`thinking` is the Claude API request field that configures extended thinking, the reasoning a model does before it answers. Leaving the field out does not have one fixed meaning, and the models fall into three groups:

- Always thinking: Claude Opus 5.6, Claude Sonnet 5.6 and Claude Opus 5.5.
- Adaptive thinking on by default: Claude Opus 5 and Claude Haiku 5.5.
- No thinking when the field is omitted: Opus 4.8 and Opus 4.7.

The model named in the request therefore decides the outcome of an omitted `thinking` field.